**Choosing a Security posture detection rule**

When a security information and event management (SIEM) system holds Security posture activities from the Claude Platform Compliance API Activity Feed, five sample rules are available as starting points. All of them filter on `type == "org_security_control_attestation_updated"`, and the choice depends on the question you want answered.

**Did someone accept a risk?** The accepted-risk rule brings in a second person to review the decision.

**Does a control need follow-up?** Alert when a person attests to it as Failed:

```sql
type == "org_security_control_attestation_updated"
AND status == "control_failed"
AND actor.type != "system_actor"
```

**Did an unexpected editor act?** Keep the `user_id` values of your attestation managers in the SIEM as `allowed_user_ids`. The rule covers recording, changing, saving again and clearing, and only a listed `user_actor` or a `system_actor` avoids it:

```sql
type == "org_security_control_attestation_updated"
AND actor.type != "system_actor"
AND NOT (actor.type == "user_actor" AND actor.user_id IN allowed_user_ids)
```

**Is one person changing an unusual amount?** Keep activities where `actor.type == "user_actor"`, group them by `organization_uuid` and `actor.user_id` over a sliding 1 hour of `created_at`, and fire where `count(distinct id) >= 10`. Replace the example threshold and window with values drawn from your organization's activity.

**Has an attestation ended by itself?** Match `action == "lapsed"` and review the control it names. Such an activity reports that the check result or current value differs from what the attestation was saved on. It does not signal that `review_date` passed, and it may arrive late.